**`--file` needs no `@` prefix**

`--file`, as found on `ant files upload` in Anthropic's `ant` CLI, natively expects a file path, so it accepts a bare one. The `@` prefix has another purpose: it inlines file contents into strings within stdin bodies and structured flag values. Any `ant` flag built to take a path follows the same rule as `--file`.

```sh
ant files upload --file ./scan.pdf
```